**Troubleshooting: is keep-tail compaction supported where I moved my app?**

Keep-tail compaction (a summary of older turns, followed by recent turns sent word for word) is a beta feature of the Claude Messages API limited to select models. After moving an app from the Claude API to another platform, check these points.

**The beta is missing.** The feature requires `compact-2026-09-04`. A beta header is how Claude Platform exposes experimental features and new model capabilities that have not yet joined the standard API, so make sure the port carries it.

**The beta is sent the wrong way on bedrock-runtime.** On Amazon Bedrock (bedrock-runtime), use the InvokeModel API and place the beta inside the request body.

**The model is Claude Mythos Preview.** For keep-tail compaction, this model is listed on the Claude API and nowhere else.

**The target is Amazon Bedrock's Messages API.** Claude Opus 5.6, Opus 4.6, Sonnet 5.6, Sonnet 4.6, Fable 5.2 and Mythos 5.2 are not on its list. The supported choices are Opus 5.5, 5, 4.8 and 4.7; Sonnet 5.5 and 5; Haiku 5.5; Fable 5.1 and 5; and Mythos 5.1 and 5.

**The target is Microsoft Foundry (hosted on Azure).** This platform has the smallest selection: Haiku 5.5; Sonnet 5, 5.5 and 5.6; and Opus 4.8, 5 and 5.5. An app built on any Claude Fable or Claude Mythos model has to switch to one of these to use the feature there.